**One repository as the record of your skills, memory stores, and deployments**

To keep Claude Platform resources in step with a repository, write one description per resource in a file, have the tooling print a plan, and approve it. Skills, memory stores, deployments, agents, and environments can all be handled this way. The command that does it is `ant apply`, which shipped on September 3, 2026 in `ant` CLI version 1.30.0. One step is easy to forget: the `claude-lock.json` lockfile that the command writes has to be committed. With it in the repository, the next run, local or in CI, modifies what already exists and does not produce a fresh set.